**The `plugin_name_taken` error**

`plugin_name_taken` is the `error_code` that Create Plugin (`POST /v1/organizations/plugins`) returns, with HTTP status 409, when the uploaded Plugin's `name` is already taken in the target marketplace. Names must be unique within a plugin marketplace. When a Plugin holds the name, the response gives that Plugin's ID in `details.plugin_id`. The endpoint belongs to the Claude Plugins API, which only Claude Enterprise organizations can use.